Kwame, an analyst at a bike-rental company, has glued his table description and a manager's question into one run-on paragraph, and even he can't see where one ends and the other begins. He wants a tidy template for turning questions into database queries.

The Claude Cookbook guide "Text to SQL with Claude" (September 23, 2024) offers one in Python for the Claude API. Its `generate_prompt(schema, query)` function opens with a role statement, puts the schema (the tables and columns) inside `<schema>` tags, puts the question inside `<query>` tags, and closes by asking for only the SQL, wrapped in `<sql>` tags.

```python
def generate_prompt(schema, query):
    return f"""
    You are an AI assistant that converts natural language queries into SQL.
    Given the following SQL database schema:
    <schema>
    {schema}
    </schema>
    Convert the following natural language query into SQL:
    <query>
    {query}
    </query>
    Provide only the SQL query in your response, enclosed within <sql> tags.
    """
```

Kwame passes in his rental schema and the manager's question, then sends the returned string to `claude-sonnet-5-5`.